Despite a title that mentions only deprecation, Claude Platform's "Model deprecations" page takes in every Claude model. For each one it gives two kinds of information. The first is lifecycle status, such as whether the model is active. The second is the retirement commitment that applies to the model. Claude Fable 5.2, Claude Mythos 5, Claude Opus 5.6, Claude Sonnet 5.6 and Claude Haiku 5.5 all fall within that scope. The address is https://platform.claude.com/docs/en/about-claude/model-deprecations.